The container that runs the Claude Code Agent on ECS is permitted to create log streams and put log events (`logs:CreateLogStream`, `logs:PutLogEvents`), to publish CloudWatch metrics (`cloudwatch:PutMetricData`), and to act as a client of its file storage (`elasticfilesystem:Client*`). Two of these grants are narrowed: metric publishing is limited to the `ClaudeCodeAgent` namespace, and file system access is limited to the specific EFS file system. All of them belong to the Task Role, one of the two IAM roles in the CDK stack of Anthropic's archived riv2025-long-horizon-coding-agent-demo repository.